Before a launch, Babajide Estrada is asked whether the agent he built on Managed Agents is configured the way Anthropic recommends for security. He wants a comparison, and he doesn't want a tool rewriting his configuration while he is only checking it.

Claude Code 2.1.304 added a command under the `/claude-api` skill that does this check:

```
/claude-api managed-agents-secure
```

It compares a Managed Agents agent's settings with Anthropic's published security guide. The command changes nothing, so the agent's settings stay exactly as they were after it runs. Babajide can read the comparison, decide which differences matter for his launch, and make any edits himself afterwards.